**Q: Surely the request goes out before I start listening?**

*Code review flagged my Go handler for Claude Managed Agents. I send the user message, then open the event stream, like any request followed by a response. The reviewer wants them swapped. Why?*

Your reviewer is right. A session's event stream delivers only events that happen after the stream opens, so anything emitted between your send and your open never arrives on it. In the Anthropic Go SDK the order is `StreamEvents` first and `Send` second, both under `client.Beta.Sessions.Events`:

```go
// 1. Open the stream
stream := client.Beta.Sessions.Events.StreamEvents(ctx, session.ID, anthropic.BetaSessionEventStreamParams{})
defer stream.Close()

// 2. Send the user message (params is an anthropic.BetaSessionEventSendParams)
if _, err := client.Beta.Sessions.Events.Send(ctx, session.ID, params); err != nil {
    panic(err)
}
```

Start reading with `stream.Next()` once both steps are done.